Token plumbing, rate limits and unannounced vendor changes all need ongoing upkeep, and a hand-written API integration hands that upkeep to a small business where no one will do it. For that reason Claude is told to skip custom API code entirely, however tidy and well documented the tool's REST API may be, and to go to Zapier whenever the Claude connector directory lacks a match. The rule comes from the build-connector skill of Anthropic's Small Business plugin, published in anthropics/knowledge-work-plugins on GitHub.